**Giving a marketplace's Plugins a default installation setting**

An organization can set one default installation setting, the setting that says which members a Plugin is for, on a plugin marketplace it owns. The default becomes the organization-wide setting of each Plugin there that lacks its own, whether the Plugin is in the marketplace now or arrives afterwards. In the Claude API this is done with `POST /v1/organizations/plugin_marketplaces/{marketplace_id}`, the Update Plugin Marketplace endpoint.